**Cached tool list and the first turn in the Claude Agent SDK**

A cached tool list removes the first-turn wait for a Model Context Protocol (MCP) server that uses HTTP or SSE transport. The Claude Agent SDK normally has the first turn of a session wait for some MCP servers to connect. For an HTTP or SSE server with a cached tool list, there is no wait, and the first turn starts with the cached tools.